**Q: What red flags does the bio-research plugin look for when it assesses a research project's impact?**

The Optimization Function Selection skill, in the bio-research plugin of Anthropic's knowledge-work-plugins repository, keeps a list of warning signs. One is being unable to articulate which evaluation framework applies to the project, such as basic science, technology development or invention. Another is scoring LOW on both axes of the framework, since the skill asks a project to score well on at least one. A mismatch between the type of project and the framework used to evaluate it is also on the list. So is never explicitly discussing impact assessment at all.